Priyanka tests a Node.js booking app, and her GitHub workflow passes two environment variables to Claude's run, one marking it as a test environment and one marking it as continuous integration. After upgrading, she needs a new place for them.

That place is the `settings` input. In Claude Code Action v1.0, the v0.x `claude_env` input is deprecated and replaced by `settings`, whose value is JSON containing an `env` object. Each variable becomes a key in that object. The migration guide shows this v0.x form:

```yaml
claude_env: |
  NODE_ENV: test
  CI: true
```

Its v1.0 equivalent is:

```yaml
- uses: anthropics/claude-code-action@v1
  with:
    settings: |
      {
        "env": {
          "NODE_ENV": "test",
          "CI": "true"
        }
      }
```

In the converted example both values are quoted strings, including `"true"`, so Priyanka can follow the same form for her variables.